**Staying in one geography without depending on one region**

Suppose requests to Claude must remain in the European Union, yet tying them to one region would give less availability than the application needs. Letting any EU region serve them meets both needs, and the same arrangement exists for the United States. Claude Models on Google Cloud (Google managed) calls this a multi-region endpoint. The EU version uses region value `"eu"` and host `aiplatform.eu.rep.googleapis.com`, while the US version uses `"us"` and `aiplatform.us.rep.googleapis.com`. For Claude 4.5 and later models, the tradeoff is a 10 percent higher cost than global.